**Q: Our endpoint detection agent is already on every Windows machine, so it will see whatever Claude Code does in a WSL session too. Is there anything extra to set up?**

Yes, because that assumption doesn't hold. When Claude Code Desktop runs a session in WSL 2, its processes run inside the WSL 2 utility VM, and Windows-side endpoint detection sensors can't see processes there.

To observe process and file activity inside the distribution, look at your endpoint detection vendor's WSL guidance. You're looking for a Linux sensor that can run within the distribution, along with the exclusions that sensor needs.

If you also want a record of the tool calls that Claude Code makes in WSL sessions, set up OpenTelemetry events.